**Q: I'm fairly new to security research and have been poking around Claude Code. I assumed the bug bounty rules would be written out in the GitHub repo's SECURITY.md. Is that where they are?**

No, the rules are kept elsewhere. The SECURITY.md file of the anthropics/claude-code repository has a short heading called "Anthropic Bug Bounty", but it does not spell out the guidelines. It points to HackerOne instead: according to that file, Anthropic's Bug Bounty Program Guidelines are defined on Anthropic's HackerOne program page, at https://hackerone.com/anthropic. HackerOne is also where, per the same policy, Anthropic's security program is managed. To read the bug bounty guidelines, open that program page rather than searching the Claude Code repository.